**Q: I finished typing in the Ruby weather server example for MCP. I've never run one of these before. How do I start it, and what should it be doing once it's up?**

Start it with this command:

```bash
bundle exec ruby weather.rb
```

That launches the Model Context Protocol (MCP) weather server written with the Ruby SDK. Once it is running, it listens for messages from MCP hosts. A host is the application that the server connects to, and Claude for Desktop is one example. To try the server's two tools, `get_alerts` and `get_forecast`, register it in a host. When you add it to Claude for Desktop's configuration, the app launches the server by running this same `bundle exec ruby weather.rb` command in the project directory that you specify.